**cognee-code**

`cognee-code` is the component of the Cognee Memory plugin for Claude Code that indexes a code repository into Cognee's code graph. Once a repository is indexed, the component queries that graph deterministically to find callers, carry out impact analysis, and report paths and endpoints. Its listing recommends it for structural code questions and for requests such as "index this repo".